**Q: We're moving our Claude Managed Agents workloads onto a self-hosted sandbox. Will our environment variable vault credentials come along, and if not, what replaces them?**

They won't work there for now: `environment_variable` credentials in Managed Agents vaults (beta) are not yet supported with self-hosted sandboxes. Where they are supported, these credentials put an opaque placeholder in the sandbox and substitute the real secret at egress, as the outbound request leaves, so the agent never sees the value.

You can reproduce that behavior yourself. Run your own proxy that replaces placeholder values with the real secrets at egress. The sandbox then carries only placeholders, and your proxy performs the swap on outgoing requests.